# Handover memo: the Claude API cost project, for the next on-call engineer

**What was tried.** We profiled our Claude API spend and then tested the shortlisted levers (individual cost changes) one at a time. Few survived, which is normal. In the worked example of Anthropic's cost-optimization cookbook, tool search had too little tool schema to work on, context editing and compaction met loops too short to trim, code execution had no numeric work, and each lever that came closest on cost lost a correct answer. The profile is what keeps lever selection from being guesswork.

**How we decided.** For each change we re-ran the eval for the affected traffic class and looked at pass rate beside cost per task. Anything cheaper but less accurate was reverted, with the reason recorded. Please apply the same rule.

**Where the rollout stands.** Keep-or-revert was settled locally on eval evidence, and the winning configuration is now shadow-running on live traffic. After cutover, leave the eval running. Then confirm the savings in the usage and cost reports, but only if this traffic can be separated from the rest, which a shared API key can prevent.

**Reading the reports.** Take "before" and "after" from one API at one bucket width, with both ends on bucket boundaries. Set `ending_at` no later than a `data_refreshed_at` that you have already observed. If someone asks for figures on cutover day:

- Tokens: a Console organization can read `usage_report/messages` with hourly buckets on both sides.
- Dollars: the legacy reports do not have today's. Use `/analytics/cost`, and wait until its `data_refreshed_at` covers both periods.